**Now that message threads store the conversation on Anthropic's side, I can delete my local history list, right?**

No. Message threads, a beta feature of the Claude Messages API (`message-threads-2026-08-12`), are best-effort: a thread expires 5 minutes after its last request, and there is no API to read one back. If you send the `thread` field yourself, your code has to hold two things. The first is a complete copy of the conversation. The second is the `id` of the latest response, which you pass as `previous_message_id` on the next request.

The local copy matters because recovery is your job. When the API can't continue a thread, you replay: you send the whole conversation again in a new create request. Without your own history, there is nothing to replay from.